A coding bootcamp instructor is putting together a short list of tools for students who build projects with Claude. For each entry she wants some sign of how widely it has been picked up, because students tend to ask whether anyone else uses a tool before they try it.

For the Security Guidance plugin, the Claude marketplace listing at claude.com/marketplace/plugins/security-guidance supplies a figure: it showed 241,800 installs. The number counts installs of the plugin, so her handout can report it in those words, as the count displayed on the listing. Beside it she can note what the plugin is for, which is security review for Claude-generated code, with warnings about potentially unsafe patterns shown before an edit proceeds. The same listing carries a "View source" link to the plugin's source.